The runbook draft at a regional newspaper reads: "1. Cancel the current credential. 2. Issue a new one. 3. Update the servers." It covers the link that the newsroom's fact-lookup assistant uses, and the order would take that link down.

The credential is the connect token of a Claude Enterprise MCP tunnel. An install of the tunnel stack disconnects when the token it uses is revoked, so the old token has to stay active while the switch is under way. The corrected runbook goes in this order:

1. An Owner (Owner or Primary Owner) creates the new token in claude.ai and leaves the old one active.
2. The operator switches each install that uses the old token.
3. Once no install uses it, the Owner revokes the old token.

This order is for routine replacement. A leaked token goes through the leaked-credential response instead.